**Can someone show what a fully filled-in token charge looks like in the Claude API cost report? I want realistic values for a test fixture.**

The sample token cost item for the legacy `GET /v1/organizations/cost_report` endpoint includes these values:

```json
{
  "context_window": "0-200k",
  "cost_type": "tokens",
  "description": "Claude Opus 5.5 Usage - Input Tokens",
  "inference_geo": "global",
  "model": "claude-opus-5-5",
  "service_tier": "standard",
  "speed": "standard",
  "token_type": "cache_creation.ephemeral_1h_input_tokens"
}
```

It describes a token charge for Claude Opus 5.5; a full item also has `amount`, `currency` and `workspace_id`. Your fixtures should cover nulls too: all of the fields above except `inference_geo` are `null` unless you group by description, and `inference_geo` is `null` if not grouping by inference geo. New integrations should use `GET /v1/organizations/analytics/cost`.